**Q: I spend half my day marking up PDFs and filling in forms. Is there anything that lets me do that from inside Claude?**

Yes. Nutrient PDF Editor is a plugin listed in the Claude marketplace, and its listing sums it up in one line: "View, annotate, fill forms, and redact PDFs directly from Claude." The longer description also names highlighting and reviewing. Put together, the plugin covers six kinds of PDF work: viewing a document, annotating it, highlighting passages, filling in forms, redacting content and reviewing the file. You do all of them directly from Claude. The plugin's page is at claude.com/marketplace/plugins/nutrient-pdf-editor, where an "Add to Claude" link is offered.